**Archiving a Claude memory store with a gcloud access token**

An access token from `gcloud auth application-default print-access-token` can authorize a request that irreversibly archives a memory store, Claude's workspace-scoped container for agent memories. Project and workspace are written into the URL path, and the POST goes out empty with `Content-Length: 0`. That combination is the Google Cloud (Anthropic managed) version of the beta Archive a Memory Store endpoint, shown here in curl:

```bash
curl https://claude.googleapis.com/v1/projects/$ANTHROPIC_GOOGLE_CLOUD_PROJECT/locations/global/workspaces/$ANTHROPIC_GOOGLE_CLOUD_WORKSPACE_ID/invoke/v1/memory_stores/$MEMORY_STORE_ID/archive \
    -X POST \
    -H 'Content-Length: 0' \
    -H 'anthropic-version: 2026-10-21' \
    -H 'anthropic-beta: agent-memory-2026-07-22' \
    -H "Authorization: Bearer $(gcloud auth application-default print-access-token)"
```